A Spanish-language real estate appraisal app on `claude-mythos-5-1` wants to catch the English interruption notice and replace it with a translation. The equality check works in one configuration and fails in another.

The notice is a placeholder progress update (beta), a `thinking` block that can end a response stopped by `max_tokens`, `model_context_window_exceeded` or `stop_sequence` shortly after a tool call or result. Its content follows the thinking `display` value. With `"updates"` (which needs the `thinking-display-updates-2026-08-18` beta) or `"summarized"`, the text is exactly:

```
This part of the response was interrupted before it finished.
```

With `"titles"`, a newline follows the same sentence, so the check must allow for it. With `"omitted"`, the block is empty and there is no text to match. A response has no such block when Resumable Messages is turned on.